**Q: Someone told me Tabnine ran on its own model before it adopted Claude. True?**

That is correct. Tabnine, the AI coding assistant, initially used a proprietary in-house large language model (LLM). Anthropic's case study on the company describes that arrangement as a temporary measure. Tabnine wanted to improve the developer experience, so it searched for a more sophisticated LLM, and the search led it to Claude. The company prioritizes privacy, security and personalization, and the case study says that Claude's security and performance met Tabnine's high standards. The model that Tabnine's team assessed during its evaluation was Claude 3.5 Sonnet.